**How to take an invention from engineering work to review with Lightbringer in Claude**

Lightbringer is a patent and invention management plugin for Claude. This guide covers an invention disclosure, the write-up of an invention that is submitted for review. It assumes that a Lightbringer organisation is already connected, and the steps show one workable order.

1. **Gather existing material.** The plugin's marketplace listing says that Claude can draw on code, design docs, tickets, and chat, because every connected tool is available to it within one conversation. Ask Claude to pull in that work and help capture the inventive parts into Lightbringer.
2. **Draft the disclosure.** New disclosures are written against the Lightbringer authoring template.
3. **Validate it.** The draft can be checked against the schema from the chat.
4. **Request analysis.** Running Lightbringer's patent-analysis suite on the disclosure returns structured feedback on three qualities: clarity, problem framing, and completeness.
5. **Update or submit.** Revise the disclosure, or submit it for review.

Eight of the plugin's tools carry "invention" in their names:

- `get_invention_template`
- `create_invention`
- `validate_invention`
- `get_invention_feedback`
- `update_invention`
- `submit_invention`
- `get_invention`
- `list_inventions`